**EFS beta: consult your account team before attaching**

Enterprise Frontier Safeguards (EFS) on Claude Platform has an extra step during its beta. Talk to your Anthropic account team before you attach a customer's bucket or register a customer's key. The reason is that the attach can affect whether Transcripts and Safety Cases arrive in your organization's buckets. The effect is not confined to the customer's storage: it can extend to your own bucket as well.